**I assumed my Admin API key would cover anything under `/v1/organizations`. Can I use it to read a service account's workspace membership?**

No. The Claude API's Get Service Account Workspace Member endpoint (`GET /v1/organizations/workspaces/{workspace_id}/service_accounts/{service_account_id}`, in the beta organization API) does not accept Admin API keys. It requires an OAuth access token that carries the `org:admin` scope.

There are two ways to get such a token. One is to log in with the `ant` command and ask for that scope:

```bash
ant auth login --scope org:admin
```

The other is a workload identity federation (WIF) rule. Whichever route you take, send the resulting token as the bearer credential in the `Authorization` header of the request.